**My unattended Claude Code Desktop task keeps stopping to ask permission. I clicked "always allow" on its file edits, yet the next run asked again. What am I missing?**

File edits are a special case. Choosing "always allow" on an edit in the task's folder moves only that one session to **Accept edits**. To cover future runs, set the task's own permission mode to **Accept edits**.

For other prompts, do a supervised run: click **Run now** after creating the scheduled task and select "always allow" on each prompt. Later runs skip most of them. The task's detail page lets you review and revoke those approvals. MCP tools marked `requiresUserInteraction` are another exception, since they prompt on every call.